At 12:00 PM PT on December 17, 2026, Claude Desktop 4.16336.0 and later stop reading three deprecated settings used in third-party (3P) deployments. A warning about this can appear in the app from November 17, 2026 on versions 4.16336.0 through 5.1231.2, but v5.11492.0, released on 2026-11-12, took the warning out without changing the cutoff. The settings are `chatTabEnabled`, `coworkTabEnabled` and `chatAdvancedFileAnalysisEnabled`.